**x86_64 Linux builds for precompiled dependencies in Claude Code cloud sessions**

The x86_64 Linux build is the one to use when a dependency provides precompiled binaries and the code runs in an Anthropic-hosted Claude Code cloud session. It matches the session's virtual machine (VM), which runs Ubuntu 24.04 on x86_64 regardless of your own operating system and CPU architecture. Ruby gems with native extensions and prebuilt Python wheels are examples of such dependencies.